**Does a failed `database` check on self-hosted Claude Managed Agents always mean I got the password wrong?**

Not always. When the readiness check on the Docker Compose stack answers `not_ready` with `database` in the state `failed`, there are two possible meanings. One is that the database rejected the server's login, and a wrong password is just one example of that. The other is that a connection already open to the database broke.

The server log distinguishes them:

```bash
docker compose logs -f cma-server
```

Should the log mention neither a rejected login nor a broken connection, verify that the server can reach the database at all.